Dana runs a design agency whose freelancers work on their own laptops. She has configured Claude Code once in the claude.ai console for everyone on her Claude for Teams plan, and she assumes the rules are locked because none of the freelancers can open that console.

What Dana set up is server-managed settings: configuration that Claude Code fetches from Anthropic's servers at startup and refreshes hourly during a session. They do give her one central place to enforce policy, and they suit organizations without mobile device management (MDM). The enforcement happens inside the Claude Code client, though, so it is a client-side control and not a security boundary. On an unmanaged device, such as a freelancer's personal laptop, getting around the settings takes neither admin rights nor sudo. Stronger guarantees come from endpoint-managed settings on devices enrolled in an MDM solution.